**The Launch stage in Anthropic's Founder's Playbook**

Anthropic's guide "The Founder's Playbook: Building an AI-Native Startup" describes startup stages called Idea, MVP (minimum viable product) and Launch. It separates the last two by what a founder has to demonstrate: "If the MVP stage was about proving your product deserves to exist, the Launch stage is about proving your business deserves to grow."

The task at Launch is to convert early traction into a growth engine that is both repeatable and sustainable. Three kinds of work run together. The product has to become production-ready, the infrastructure beneath it has to be hardened, and an actual company has to be built around the product.

That third job changes the founder's role. During the Idea and MVP stages a startup revolves around its founder, and the guide treats this as natural, because those stages call for full situational awareness and tight feedback loops. At Launch, a founder who still tries to hold every thread personally turns into a bottleneck. The guide does not ask founders to remove themselves from the company. It asks them to build operational systems that free their attention for the decisions that only a founder can make.

The playbook ranks finding product-market fit as the hardest problem in the early startup lifecycle, and says the challenge at Launch is keeping it. A company with real product traction may still fall apart if the organization around the product cannot keep up. Four failure modes are named: technical debt comes due, the founder becomes the bottleneck, security and compliance can no longer be deferred, and the company expands before it is ready.